A logistics company is building an agent that reconciles shipping manifests. The developer wants production runs to execute shell commands inside the company's AWS account, and test runs to execute on her workstation. She looks for a call that registers each place to run and finds none.

Claude Managed Agents on Amazon Bedrock (beta) has no environments API. The sandbox, meaning the place where the agent's tools run, is chosen for each session at creation. Set the session's `environment_id` to the sandbox's Amazon Resource Name (ARN):

* For production in the AWS account, use the ARN of the company's Amazon Bedrock AgentCore Runtime or one of its endpoints.
* For tests on her own machine, use the Amazon Bedrock project's self-hosted environment ARN.

The field's spelling depends on the SDK language: `environmentId` in Java, `environmentID` in PHP, and `EnvironmentID` in C# and Go.